**Q: I store chat history in my own database schema and rebuild the messages on each turn. With Claude's web search tool in the mix, what do I have to preserve?**

Preserve the assistant's content blocks exactly as the Claude API returned them, and send them back that way. Two encrypted fields must make the round trip in a multi-turn conversation: `encrypted_content`, found on every `web_search_result`, and `encrypted_index`, found on every `web_search_result_location` citation.

A schema that keeps only the answer text, titles and URLs loses both. A column that truncates long strings is also a problem, because a missing or modified `encrypted_content` makes the request fail with a 400 validation error. Storing each assistant turn's `content` array whole avoids having to rebuild these blocks.